Reading its own definition is all that Anthropic's role in a linked AWS account is permitted to do. To get there, supply the 12-digit account ID in the Verification Portal and respond to **Which kind of AWS account is this?** An AWS account admin runs the setup next, and **Or use the AWS CLI** shows the commands in case you need to forward them. The role that Anthropic receives is named `AnthropicVerification`.